An events company ran a pilot in which an agent drafted seating plans from an uploaded package of instructions. The pilot has ended, and the developer wants the package itself gone from the platform.

That package is a custom skill, a set of agent instructions in the `SKILL.md` format used with Claude Managed Agents. The Claude Platform Skills API removes a skill through the Delete Skill operation, which uses the `DELETE` method on the skill's own path:

```
DELETE /v1/skills/{id}
```

With a skill ID of `skill_abc123`, the request is `DELETE /v1/skills/skill_abc123`. The path matches the one for Get Skill, so the developer can first send `GET /v1/skills/skill_abc123` to confirm it is the seating-plan skill. The path stops at the ID; a longer path ending in `/versions/{version}` targets a single version instead.